**Retrieving token usage by user over a date range**

To see how many tokens each user consumed across a range of dates, the Claude API has a beta organization analytics operation that Anthropic's reference marks as [Legacy]. The request uses the GET method on this path:

```
GET /v1/organizations/analytics/user_usage_report
```

The operation is named "Get Per-User Token Usage", and the API reference lists it on the page titled User Usage Report.